A developer of an interactive fiction game wants a startup check: ask the API whether the chosen Claude model can summarize old chapters, and if so, assume the reasoning in recent turns survives the summary.

The Models API answers only the first half. Its `capabilities.compaction` field, read with the `compact-2026-09-04` beta header, reports on-demand compaction itself, the beta in which a request returns a signed `compaction` block summarizing earlier messages. The field says nothing on the append-only form, where thinking in the kept turns stays valid under preserved thinking.

The game can use `capabilities.compaction` to learn whether on-demand compaction is supported. For the thinking-preserving form, the developer needs the Availability section of `https://platform.claude.com/docs/en/build-with-claude/compaction-thinking-blocks`, which names its models and platforms. A model not listed for the game's platform should be treated as lacking the form.